**Q: If I bump `max_uses`, does that lift my organization's web search rate limit on Claude?**

No, those are separate things. `max_uses` is a setting on the `web_search` tool in a Messages API request, and exceeding it produces the `max_uses_exceeded` error code. Exceeding a rate limit produces `too_many_requests` instead.

Your organization's web search rate limit is shown in the Claude Console, on the Rate limits page at https://platform.claude.com/spending/rate-limits. To request a higher limit, contact sales from that same page. Check the number before submitting large jobs to the Message Batches API, which throttles web search requests for each organization, so large batches with many searches might take longer to complete.